Cyclists using a voice navigation companion want brief replies once they start riding. The app's long system prompt is cached, and the developer wants to shorten answers without touching it.

The Anthropic Python SDK pattern keeps the stable prompt in top-level `system`, marked with `cache_control`, and adds a mid-conversation system message after the rider's turn:

```python
response = client.messages.create(
    model=MODEL_ID,  # must support mid-conversation system messages
    max_tokens=16000,
    system=[{"type": "text", "text": STABLE_SYSTEM, "cache_control": {"type": "ephemeral"}}],
    messages=history + [
        {"role": "user", "content": user_message},
        {"role": "system", "content": "Terse mode enabled - keep responses under 40 words."},
    ],
)
```

`STABLE_SYSTEM` stays unchanged, so the cached prefix is preserved, and the appended instruction has operator authority. Its position is valid in the Claude API because it follows a user message and ends the list; on later requests an `assistant` turn must come after it. No beta header is needed, but an unsupported model returns a 400.